**Unexpected actions after reading a repository**

Suppose Claude Code works in a repository and takes steps that the operator never expected. One possible cause is the repository's own README: unusual instructions written there might be folded into what Claude Code does. Content influencing an agent this way, whether it comes from files, webpages, or user input, is sometimes called prompt injection, and a README with odd instructions is a concrete case of it.